`sessions.get` is a broad read permission on Claude Models on Google Cloud (Anthropic managed). It authorizes reading the session itself, its event history (`GET /v1/sessions/{session_id}/events`), its event stream (`GET /v1/sessions/{session_id}/events/stream`), its resources, and its threads along with each thread's events and stream. The predefined IAM role `roles/claude.viewer` holds `sessions.get`, which means anyone granted that role can read the full event history of every session.